A team lead has been measuring her developers' use of AI only by how many hours each ticket takes, and she suspects the number misses something. Internal research at Anthropic, cited in its 2026 Agentic Coding Trends Report, points to what may be missing. Engineers reported a net decrease in time spent per task category, but a much larger net increase in output volume. The report says this suggests that AI raises productivity primarily through greater output rather than simply doing the same work faster. Its examples of greater output are more features shipped, more bugs fixed and more experiments run. A team lead who follows that reading would count finished work alongside hours per ticket. The finding rests on what engineers reported in Anthropic's own research.